**Claude Fable 5.2 output speed**

Claude Fable 5.2 generates output up to 30% faster than Claude Fable 5.1, according to Anthropic. The figure is stated as an upper bound ("up to"), and the comparison is specifically with Fable 5.1. Anthropic announced the speed gain together with a lower price: Fable 5.2 is 20% cheaper than Fable 5.1 per million input and output tokens.